Mei, a graphic designer, keeps all her fitness records in Apple Health. Before adding anything to Claude, she wants to know exactly which kinds of data it could read there, especially overnight recovery and her runs.

The athletedata plugin in the Claude marketplace lists seven Apple Health tools, and each name states what it retrieves:

```
apple_health_get_body_composition
apple_health_get_hrv
apple_health_get_resting_hr
apple_health_get_run_stream
apple_health_get_sleep
apple_health_get_vo2max
apple_health_get_workouts
```

For recovery, the relevant ones are `apple_health_get_sleep`, `apple_health_get_hrv` for heart rate variability, and `apple_health_get_resting_hr` for resting heart rate. For running, `apple_health_get_workouts` and `apple_health_get_run_stream` apply, with `apple_health_get_vo2max` alongside them. The remaining tool, `apple_health_get_body_composition`, concerns body composition. Mei can ask about her training in plain language, since the athletedata listing says Claude answers such questions from the user's own numbers.